After a reorganization, a sports-equipment manufacturer's IT developer has a spreadsheet of sixty Slack channels whose Claude configuration must change. He also can't tell where a given channel's current settings come from.

The Claude Tag API suits both jobs if the company has a Claude Enterprise organization. It opened in beta on October 23, 2026 and manages Claude Tag settings on Slack channels and Slack workspaces. Its endpoints sit under `/v1/organizations/claude_tag/` and can:

- read and change those settings,
- show which settings apply in a channel and where each comes from,
- attach Access bundles.

His script can first check what applies in each channel, then make the changes from the spreadsheet. Requests use the `experimental-claude-tag-2026-10-21` beta header. The API is not available to Claude Platform (Claude Console) organizations.